Reliable knowledge cutoff is the term for the date through which a Claude model's knowledge is most extensive and reliable. Claude Sonnet 5.5 has a reliable knowledge cutoff of June 2026. The model also has a second date in its specifications, the training data cutoff, and for Claude Sonnet 5.5 the two coincide at June 2026.